Midway through the fiscal year, a head of security at a retailer finds a tool he wants, but asking for new money would mean another round of approvals. His company already has a commitment with Anthropic, and he wonders whether any of it can cover the tool.

Claude Marketplace purchases address this case. An eligible organization that has an Anthropic commitment can put a portion of it toward eligible agents and products from participating partners, which are listed on the Marketplace's "Agents and products" page. The spend comes from budget the organization has already approved, so no new budget request is needed. The conditions matter: only a portion of the commitment applies, and both the organization and the product must be eligible. Buying through Claude Marketplace is in limited preview, so he confirms eligibility by selecting "Request to buy" or talking to his Anthropic account team.